Oksana maintains an MCP (Model Context Protocol) server for her team's monorepo, and one of its tools returns about 120,000 characters of text. In Claude Code, that result never lands in the conversation. It is saved to disk, because it passes the default threshold of 50,000 characters.

As the server's author, she can lift that threshold for this one tool. She adds `_meta["anthropic/maxResultSizeChars"]` to the tool's entry in the server's `tools/list` response:

```json
"_meta": {
  "anthropic/maxResultSizeChars": 150000
}
```

Claude Code raises that tool's threshold to the value she wrote, so 120,000 characters now fit. The setting is per tool, and her other tools keep the 50,000-character default. There is a hard ceiling of 500,000 characters, so annotating a larger number would not take the threshold past it.